A developer building a Vaadin application may need to consult up-to-date documentation, check a Java API, or find an add-on in the Vaadin Directory. All three tasks are covered by one plugin in the Claude plugin marketplace, whose listing offers current Vaadin documentation lookups, Java API lookups and Vaadin Directory add-on search. That plugin is named Vaadin, and its stated purpose is building Vaadin applications.